**Who can fix a wrong note**

Grace, a new hire on a customer support team, sees Claude name the wrong escalation contact in the team's Slack channel. She starts filing an IT ticket, thinking only an administrator can change what Claude knows.

She can fix it herself. With Claude Tag, anyone in the channel can save, read, and correct that channel's memory by talking to Claude directly in the channel. Grace asks `@Claude what do you remember about this channel?`, finds the outdated contact, and tells Claude to update the entry.

There is also an administrative route. An Owner in the Claude organization can view, edit, or delete the memory files of a workspace and its channels. The workspace's memory files are in Claude Tag admin settings, at https://claude.ai/admin-settings/claude-tag.